An online tutoring app wants the first student of the morning to get a quick reply, even though every request carries a very long curriculum prompt. Its live calls to `claude-opus-5-6` use adaptive thinking and high effort.

The Claude API handles this with a prompt cache pre-warm, a `max_tokens: 0` request that writes the shared prefix to the cache before traffic arrives. For adaptive-thinking traffic, the pre-warm should carry the same `thinking` and `effort` values as the real requests, because both are rendered into the prompt. In Python:

```python
client.messages.create(
    model="claude-opus-5-6",
    max_tokens=0,
    thinking={"type": "adaptive"},
    output_config={"effort": "high"},
    system=[{
        "type": "text",
        "text": SYSTEM_PROMPT,
        "cache_control": {"type": "ephemeral"},
    }],
    messages=[{"role": "user", "content": "warmup"}],
)
```

Those two values are examples that happen to match this app. If the live traffic used another effort level, the pre-warm would send that level instead.